**The `anthropic_beta_environment` data source**

The Anthropic Terraform provider, published on the Terraform Registry as `anthropics/anthropic`, manages an Anthropic organization and its Claude Managed Agents resources as code. The provider is in public beta, so breaking changes may require updates to a configuration. One of its data sources, `anthropic_beta_environment`, reads a unified Environment resource. The resource is unified in that a single type covers both cloud environments and self-hosted environments.

The data source takes very little input. Its one required argument is `environment_id`, a String, and its one optional argument is `betas`, a List of String. Every other attribute is read-only. At the top level there are nine read-only attributes: `archived_at`, `config`, `created_at`, `description`, `id`, `metadata`, `name`, `scope` and `updated_at`. Of these, `id` is the ID of the resource.

The `config` attribute is the one that separates the two kinds of environment. It holds the environment configuration, which is either Anthropic Cloud, under `config.cloud`, or self-hosted, under `config.self_hosted`. The two branches differ greatly in depth. The nested schema for `config.self_hosted` lists no attributes. The `config.cloud` branch contains two read-only nested blocks: `networking`, which is the network configuration policy, and `packages`, which is the package manager configuration.

```
config
  cloud
    networking
    packages
  self_hosted   (no attributes listed)
```